An architecture firm wants Claude to reach its internal documentation and search servers, and the engineer issues certificates from the firm's own certificate system. The request form asks which hostnames to include and who signs.

For the "Your own server certificate" option of a Claude Enterprise MCP tunnel, begin with a self-signed root certificate authority (CA), dedicated to the tunnel, that meets all the CA certificate requirements. Save its certificate as `ca.crt`. Issue `tls.crt` and `tls.key` directly from that root, meeting all the server certificate requirements.

The names build on the domain shown on the tunnel's page in claude.ai, in one of two ways:

* The wildcard `*.<your-tunnel-domain>`
* Each route's hostname, where a route maps a name to an internal server

With the domain `abc123.tunnel.anthropic.com`, a route named `docs` has the hostname `docs.abc123.tunnel.anthropic.com`.